**Q: How many distinct URL patterns do I need to handle in a client for the Zoom SCIM2 API, and what are they?**

Four path templates cover the whole Zoom SCIM2 API, as inventoried by the Zoom Plugin for Claude in Anthropic's knowledge-work-plugins repository:

```
/scim2/Groups
/scim2/Groups/{groupId}
/scim2/Users
/scim2/Users/{userId}
```

Two of them address groups and two address users. In each pair, the shorter path is the one for listing and creating, while the path with a placeholder, `{groupId}` or `{userId}`, targets a single group or user. All 11 operations of the API fall on these four templates, under the base URL `https://api.zoom.us`.